**My bill suggests more calls than my eval results show**

*The eval for our Claude app scored a fixed set of cases, but the invoice implies far more requests went out. I can't tell from the output where they came from. How do I avoid this blind spot?*

If your runner retries on 429 or overloaded errors and doesn't log it, the extra attempts leave no trace in the results. Have the runner record the retry count with each attempt.

Once that number is stored, you can compare attempts run against attempts scored directly from the eval data. The gap between the two should be something you can read in your own files, rather than something you first learn about from the bill.